At the end of a product launch, Kwame, an operations engineer at a retail startup, has old drafts stored through the Claude API that nobody needs anymore. He wants to remove them one at a time and is looking for the right request.

In the Claude Files API, removal is the Delete File operation. It uses the HTTP DELETE method on the path of the individual file:

```
DELETE /v1/files/{file_id}
```

Kwame replaces `{file_id}` with the identifier of the draft he wants gone and repeats the call for each one. The same path, `/v1/files/{file_id}`, answers a GET request with the file's metadata, so the method is what makes this a deletion. If he needs to review what is stored first, a GET request to `/v1/files` lists the files.